At a machine learning startup, a research engineer plans to launch a very large number of agent runs at once. Some need graphics processors, each uses a custom container image, and he does not want to wait long for them to start.

Modal is a supported provider for self-hosted sandboxes, the Claude Managed Agents feature that moves tool execution to a customer-configured environment, released in public beta on May 19, 2026. Modal is a cloud platform built for AI workloads, and its sandboxes share the same foundation as Modal's functions, storage and networking primitives. According to Anthropic's announcement, Modal's custom container runtime delivers sub-second startup on any image, scales to hundreds of thousands of concurrent sandboxes, and provides CPU and GPU resources on demand. Those three claims correspond to his questions about start time, volume and hardware.